Comparing Claude Enterprise spend from before and after members move to unified Claude (chat and Claude Cowork combined in the same conversation) requires knowing where the usage now shows up. Counting and billing work as they did, but the reporting differs: for a member who has moved, most chat and Cowork usage appears on a line of its own. That line is named "Chat and Cowork unified".